**Q: Our team is writing a runbook for moving to new Claude model releases. What checks belong in it before we flip production over?**

Put five checks in it, in this order:

1. See whether the new model has data retention requirements. Claude Fable 5.2 is one model that does.
2. Follow that model's migration guide. Swapping only the model ID can produce errors.
3. Audit your prompts against the new model.
4. Sweep the effort parameter, which sets how much the model thinks, calls tools, and verifies its own work. The default level can differ between models, and so can the amount of thinking at any given level.
5. Measure score and cost per completed task, and set both beside your current model's numbers.